**What does `/memory` do in Claude Code?**

It shows where your instruction and memory files live: CLAUDE.md, CLAUDE.local.md and other memory file locations, across both user and project scopes. User and project CLAUDE.md entries appear in the list even when those files haven't been created yet. Choosing an entry opens the file in your editor, and a file that doesn't exist is created first, so the command is also a quick way to start a CLAUDE.md. From the same command you can switch auto memory (the notes Claude writes itself) on or off and open what Claude has saved.